**The `saved for this folder` spawn mode line in Claude Code Remote Control**

`claude remote-control` starts the Claude Code server that lets claude.ai/code and the Claude mobile app reach sessions on your machine. If its startup output includes a `Spawn mode` line marked `saved for this folder`, the server is using a spawn mode, such as `same-dir` or `worktree`, that was saved earlier for this project. To run once in another mode, pass `--spawn <mode>`:

```
claude remote-control --spawn worktree
```